**Scheduled work tab: deleting routines**

The **Scheduled work** tab is where an Owner deletes a channel's routine in Claude Tag. Routines are the scheduled and run-once tasks set up with Claude in Slack channels or direct messages. A second method needs no admin page: ask Claude to delete the routine in the channel or direct message where it was set up. Either way, the routine and the sessions it ran are deleted, whereas pausing it keeps it on record.